A scope cut, added resources or an extended timeline: when only a significant intervention like these would keep a project from missing its commitments, its status is Off Track. The other signs are being significantly behind plan and facing a major blocker or risk with no clear mitigation. The stakeholder-update skill in Anthropic's product-management plugin assigns this state the color Red in its Green/Yellow/Red framework, and tells the writer to report it when they truly need help, before it is too late.